**Errors returned by blocked calls**

Blocked calls are Claude API requests that fail, starting the week of December 14, 2026, in Anthropic-hosted Claude Code cloud sessions with **None** or **Limited** network access because they use another organization's credential. With an API key, most return HTTP 403 and this message:

```text
Access restricted by network policy. Contact IT Administrator.
```

File uploads and downloads return HTTP 404 instead. Some Managed Agents errors start with `Requests sent from a sandbox with restricted network access` or `The organization that sent this request is not allowed from this sandbox`.